`PROMPTFOO_PYTHON` is the environment variable that overrides the Python binary used by promptfoo, the evaluation tool in the Text-to-SQL with Claude cookbook from Anthropic's claude-cookbooks repository. It accepts either a path, such as `/path/to/python3.11`, or just the name of an executable in the PATH, such as `python3.11`.

```
export PROMPTFOO_PYTHON=/path/to/python3.11
```